**Q: I have several `missing_fiat` issues across different tokens and dates. I believe TRES lets me price them all in one call, with one request per issue. Do I have that right?**

You do. TRES Finance's `getBatchStatelessPricingByAssetClass` query prices multiple assets at once. Each request supplies `assetClass` (the asset class ID as a string), `currencies` and `timestamp`.

```graphql
query GetBatchPricing($requests: [GetBatchPricesByAssetClassRequest]!) {
  getBatchStatelessPricingByAssetClass(requests: $requests) {
    prices
    assetClassId
    symbol
  }
}
```

```json
{
  "requests": [
    { "assetClass": "4272", "currencies": ["USD"], "timestamp": "2018-06-18T19:13:45Z" },
    { "assetClass": "9082", "currencies": ["USD"], "timestamp": "2020-11-27T20:06:54Z" }
  ]
}
```

The tres-cost-basis skill in the TRES Finance plugin for Claude Code tells Claude to build one request per `missing_fiat` issue from its `assetClass.id` and `tx.timestamp`, show you the prices found, and apply them by bulk fiat edit only if you confirm.